After long refactoring sessions, Hannah copies the transcript by hand into another window to get a handoff note for a colleague, and the note misses the project conventions. A Claude Code mod can produce that note with `$.model.fork`, a method of the mods API:

```javascript
await $.model.fork({ prompt: 'Write a handoff note for this work.' })
```

A fork uses the session's model and the session's system prompt. Its messages are the conversation so far, followed by the mod's `prompt` as a user message. CLAUDE.md and other project context are included, as in the conversation's last request, so the model sees her conventions.

One limit matters: Claude's tools are present in the forked request, but the model can't call them. Hannah can ask the fork to describe what already happened in the conversation, but it can't run a tool to look up something new.